The tool runner is a beta helper built into the Claude SDKs. It takes over the agentic loop, which is the repeated exchange in which Claude asks for a tool, the application runs it, and the result goes back to Claude. Error wrapping and type safety are handled by the runner as well. A developer defines tools with the SDK's helpers and passes them in, with no hand-written code for tool calls, tool results, or conversation management.